**Q: Am I right that Claude for Manufacturing only marks our time setup as checked if the offset test actually ran and the timestamps matched? We may not have an event that two systems share.**

That's right. The offset self-check in the onboarding skill's `time-config.md` compares one event's timestamps from two systems after converting them to one zone. When the skew between them is zero, or within the systems' recording granularity, the declared configuration is consistent with the data and Claude records it as checked, with the date. When no shared event exists, the test cannot run. The configuration then counts as declared but not verified, so Claude records it as unverified and adds it to the gaps list.